**Q: I don't really care about Canopy. If I want the long-horizon demo agent to build my own app idea, how does Claude Code help me write the spec?**

The CLAUDE.md in Anthropic's archived riv2025-long-horizon-coding-agent-demo repository covers this as Path B, an interactive way to create a BUILD_PLAN file. Claude Code is told to ask you what the app does and who it is for, then about your tech stack preferences, then about key features, pages and data models. It reads `prompts/BUILD_PLAN_TEMPLATE.md` for the skeleton structure and generates `prompts/{name}/BUILD_PLAN.md`, filling in all sections from your answers. You see the generated plan, and Claude Code iterates on it until you approve. Two further files are optional: `prompts/{name}/EXAMPLE_TEST.txt` and `prompts/{name}/DEBUGGING_GUIDE.md`.